In the Anthropic C# SDK, `AuthToken` is the `AnthropicClient` property meant for an access token used as the credential for Claude API calls. A token issued by Workload Identity Federation is one example of what belongs there. Its environment variable counterpart is `ANTHROPIC_AUTH_TOKEN`, and its default value is none. A Developer API key goes in a separate property, `ApiKey`.